**Q: My company blocks other Claude accounts on our work computers. I figured I could still use a Claude API key in the desktop app, but it's unavailable. Why?**

The block covers more than it used to. Claude Desktop v4.23118.0 (2026-11-05) changed the organization setting that blocks other accounts on a computer. Once a member of the organization has signed in on that computer, the Claude API key, Console sign-in and the computer's own third-party setup are unavailable too. They stay unavailable while the block lasts, so an API key is not a way around the setting on a computer where a member has signed in.